**Q: I'm new to the Claude API. My logs suggest most output is thinking, while the answers themselves are short. Can I reduce that?**

You have two levers. The first is lowering the effort setting; where turns differ in what they need, set effort per message. The second is turning thinking off entirely, which is the steepest trade.

Both exchange capability directly for speed, so neither counts as an improvement until your eval shows quality held. When you time the change, look at two things: the typical wait and the slow tail, meaning the slowest tasks in the run. Those two respond to different levers, so an average alone won't tell you enough.